When a runner quits within seconds of launch and repeats the same exit on every restart, its configuration or its host may be preventing it from starting. In Claude Code self-hosted environments, which run cloud sessions on runners in your network and are in public beta for Team and Enterprise plans, this is called a failed start. It needs different handling from other exits: shortening the gap between restarts changes nothing, and it continues until someone reads the output and corrects the cause.